**Q: If I submit through Batches, can I still require a tool call with `tool_choice: {type: "any"}` on Claude Opus 5.5?**

No. Forced tool use, meaning `tool_choice: {type: "any"}` or `{type: "tool", name: ...}`, is refused in Batches and on `count_tokens` just as in a regular Claude API request. The 400 reads `tool_choice: type "tool" and "any" are not supported for this model.` It affects Claude Fable 5.1/5.2, Claude Mythos 5.1/5.2, Claude Opus 5.5/5.6 and Claude Sonnet 5.5/5.6.

Two alternatives exist. One is structured outputs. The other is automatic tool choice, with a prompt instruction telling the model to call the tool and `strict: true` so that the arguments are schema-valid:

```json
{"tool_choice": {"type": "auto"}}
```